**When to downsample images for Claude Opus 5.6**

Downsampling is the way to hold image token use down on Claude Opus 5.6 when fine detail isn't needed. Left at full resolution, an image can take about triple the tokens it took on Claude Opus 4.6, 4.5 or 4.1. Those models stop at 1,568 pixels on the long edge and 1,568 visual tokens; Claude Opus 5.6 allows 2,576 pixels and 4,784 visual tokens. The increase comes from high-resolution image support, which applies automatically.